A trial's summary, objectives, design and population make up protocol sections 1-6 and land in `02_protocol_foundation.md`. Administration and dose modifications make up sections 7-8 and land in `03_protocol_intervention.md`. Those two files are the outputs of Foundation (step 2) and Intervention (step 3) respectively, in the workflow of the Clinical Trial Protocol skill from the GitHub repository anthropics/healthcare.